The MagicSchool Connector for Claude is designed to be import-only. It can save new content that a user chooses to send into MagicSchool. It cannot read, search, retrieve or export what already exists there: MagicSchool documents, Resource Library items, chat history, student data, classroom data, connected school systems or district knowledge. The connector is listed on the Claude marketplace as MagicSchool AI.